Who is in control of each building block that a Model Context Protocol (MCP) server offers? The answer depends on the primitive. The user controls one of them, Prompts. The application controls another, Resources. The language model controls the third, Tools. Version 2026-07-28 of the MCP specification presents this user, application, and model split as the control hierarchy of its server primitives.